**Request-level `speed` and how server-side fallback inherits it**

A request's top-level `speed: "fast"` also reaches the models that take over after a refusal in Claude API server-side fallback. Each fallback attempt runs, and is billed, at fast speed when you have fast mode on that particular fallback model. Without fast mode there, or once that model's fast mode rate limit is reached, the attempt uses standard speed. The request-level setting is only a default: any `speed` written on an individual fallback entry overrides it.